Imagine a tool that answers questions about a company's product manuals, where users want to see the text behind every statement. Claude can tie each claim in its answer to the exact passage of the supplied documents that supports it. The Claude Platform feature that produces answers of this kind about your documents is called Citations.